Whether requests go to the Claude API directly, to Microsoft Foundry, to Claude Platform on AWS, to Amazon Bedrock or Amazon Bedrock (bedrock-runtime), or to Claude Models on Google Cloud in its Anthropic managed or Google managed form, a stable way exists to let Claude act in your application's browser. Claude Managed Agents is where it is currently missing. The feature is the browser use tool, `browser_toolset_20260801`.